A retry that redeems a Claude API fallback credit token (beta) may have two forms open to it: continuing the refused output or resending the unchanged request. When continuation is allowed, resending also works, provided that no server or MCP tools ran ahead of the refusal. One refusal field signals this by being `true`, although certain cloud platforms can omit it even when a token is present. That field is `fallback_has_prefill_claim`.